**Delete External Storage (Claude API, beta)**

Delete External Storage is a beta organization endpoint of the Claude API that removes one External Storage. It uses the HTTP `DELETE` method, and the storage to remove is named by its ID in the last segment of the path:

```
DELETE /v1/organizations/external_storage/{external_storage_id}
```

A call doesn't always erase the storage. Depending on the storage's status and on Enterprise Frontier Safeguards workspace policies, the endpoint can answer with an HTTP 400 instead.